**Support for API version 2026-10-21 in Ruby**

A Ruby application that needs Anthropic API version 2026-10-21 should know that support for it arrived as a breaking change in the Anthropic Ruby SDK. Listing spend limits filtered by workspace, through `workspace_id`, and working with the `usage_tier` scope type on that list both came in the same release. That release was `anthropic-sdk-ruby` 2.0.0, which shipped on 2026-10-21, the same date that names the API version.